Pricing is the Claude Platform page to open for the complete list of prices: https://platform.claude.com/docs/en/about-claude/pricing. The list includes batch discounts and prompt caching rates. For Claude Opus 5, as one example, base prices are $5 per million input tokens and $25 per million output tokens, the Batch API takes 50% off both, and a prompt cache read costs $0.50 per million tokens. The price of a cache read differs by model, so the Claude Opus 5 figure should not be carried over to other Claude models.